On her first morning in the housing clinic, a second-year student inherits a tenant's case and asks herself what to do before anything else.

The handoff memo she received, built from the `/semester-handoff` template in Anthropic's legal-clinic plugin (anthropics/claude-for-legal), answers that in its Pending deadlines section. The dates there are pulled from the clinic's `deadlines.yaml` file and laid out in a table:

```markdown
| Due | Type | Description | Notes |
|---|---|---|---|
| [date] | [type] | [one-line] | [if tight: "URGENT — due within [N] days of semester start"] |
```

A tight deadline carries the URGENT note, counted in days from the start of the semester, so she can scan the Notes column for it. The template also states her assignment: the "Incoming student's first job is to confirm these are accurate and owned." She checks each date and makes sure someone is responsible for it.